Go programs that want Claude's response to match a plain JSON schema, the feature known as structured outputs, can write the schema as an ordinary map. With the Claude Go SDK, that `map[string]any` reaches `client.Messages.New` through the `OutputConfig` field of `anthropic.MessageNewParams`. The field takes an `anthropic.OutputConfigParam`, whose `Format` wraps the map as the `Schema` of an `anthropic.JSONOutputFormatParam`.

```go
schema := map[string]any{
	"type":                 "object",
	"properties":           map[string]any{"email": map[string]string{"type": "string"}},
	"required":             []string{"email"},
	"additionalProperties": false,
}

message, _ := client.Messages.New(context.TODO(), anthropic.MessageNewParams{
	Model:     anthropic.ModelClaudeOpus5_6,
	MaxTokens: 1024,
	Messages: []anthropic.MessageParam{
		anthropic.NewUserMessage(anthropic.NewTextBlock("Extract the email: John Smith (john@example.com)")),
	},
	OutputConfig: anthropic.OutputConfigParam{
		Format: anthropic.JSONOutputFormatParam{Schema: schema},
	},
})
```